# Placing a cache breakpoint around a system message

A prompt cache breakpoint in the Claude Messages API is a `cache_control` marker on a content block, and it ends the prefix to be cached. When a conversation gains a mid-conversation `role: "system"` message, the general rule is to mark the last block that does not vary between requests and to add the message after it. The end of the top-level `system` field, the end of the tool definitions and a settled point in the history all qualify. Since the message falls outside the prefix, the prefix hash is unaffected and the cache hit survives.

Turn-scoped messages add a restriction. These have `clear_at: "next_user_message"` (beta header `mid-conversation-system-clear-at-2026-08-21`) and are cleared, meaning no longer shown to the model, once a later user message exists. A cleared message takes no part in any cache key, so the API refuses a marker on its blocks with "cache_control is not permitted on a turn-scoped system message". The marker belongs on the final block of the user turn just before it:

```json
[
  {
    "role": "user",
    "content": [
      {
        "type": "tool_result",
        "tool_use_id": "toolu_07",
        "content": "...",
        "cache_control": { "type": "ephemeral" }
      }
    ]
  },
  {
    "role": "system",
    "clear_at": "next_user_message",
    "content": "The build queue is paused."
  }
]
```

These are the last two messages of a longer tool loop. Top-level automatic caching handles the restriction itself by skipping turn-scoped messages in its choice of breakpoint.

This position also limits the work on the next request. When a new user message clears the notice, the breakpoint on the `toolu_07` result continues to match, and reprocessing covers just the single assistant turn between the notice and that user message. A breakpoint set further back in the conversation matches as well.